Chioma administers cloud tooling for a game studio that uses Claude through Google Cloud. A developer asks her how to pull down the results of a bulk dialogue-writing job, and in particular where the project and workspace identifiers belong.

For Google Cloud (Anthropic managed), both identifiers are part of the URL. The request goes to `claude.googleapis.com`, names the project, the `global` location and the workspace, and ends with `/invoke` followed by the Retrieve Message Batch results path. The bearer credential is an access token printed by `gcloud auth application-default print-access-token`:

```bash
curl https://claude.googleapis.com/v1/projects/$ANTHROPIC_GOOGLE_CLOUD_PROJECT/locations/global/workspaces/$ANTHROPIC_GOOGLE_CLOUD_WORKSPACE_ID/invoke/v1/messages/batches/$MESSAGE_BATCH_ID/results \
    -H 'anthropic-version: 2026-10-21' \
    -H "Authorization: Bearer $(gcloud auth application-default print-access-token)"
```

`MESSAGE_BATCH_ID` is the ID of the Message Batch, and the response is a `.jsonl` stream with one JSON object for each request.